**Q: Everyone here has a Google Workspace account. Which auth for Claude Desktop on 3P + Google Cloud's Agent Platform?**

Use in-app Google sign-in, configured with the `inferenceVertexOAuth*` keys. It is meant for organizations whose users have Google Workspace or Cloud Identity accounts. Each person signs in with their own Google account inside Claude Desktop on 3P, nothing has to be placed on devices beforehand, and Cloud Audit Logs record a per-user identity for calls to Google Cloud's Agent Platform (formerly Vertex AI). Check one thing first: if your organization enforces a Google Cloud session length of a few hours or less, the refresh token the app stores follows that policy, and users will be asked to sign in again each time it expires.